**Scratch environments and stubbed tools for sweep replays**

A scratch environment or a set of stubbed tools keeps a Claude API effort sweep from altering real state. One or the other is required before replaying any sample request whose tools mutate something, because each replay executes those tools again. Where neither can be arranged, the sweep covers only the requests that are safe to replay, and its report says that the sample was limited. No effort measurement is worth a production mutation.